Keys whose names start with `selfHosted`, such as those for a self-hosted session host, are not accepted in a policy's `desktop` block once the Claude apps gateway runs Claude Code v2.1.300 or later. The `desktop` block is the part of a managed policy in `gateway.yaml` that carries Claude Desktop settings. If any such key is present, the gateway fails at boot, so delete these keys before moving the gateway to v2.1.300 or a newer release.